# What Claude Code's Child Processes Can See (Versions 2.1.128 to 2.1.136)

Claude Code, Anthropic's agentic coding tool for the terminal, starts other processes while it works: commands run through the Bash tool, hooks, MCP servers and LSP servers. Several releases in the 2.1.128 to 2.1.136 range changed what information reaches those processes.

Version 2.1.128 removed something. From that release on, Bash, hook, MCP and LSP subprocesses no longer inherit `OTEL_*` environment variables, the variables that configure OpenTelemetry. As a result, an OTEL-instrumented application launched through the Bash tool stopped picking up the CLI's own OTLP endpoint.

Version 2.1.132 added an identifier. The Bash tool's subprocess environment gained `CLAUDE_CODE_SESSION_ID`, and its value is the same as the `session_id` that hooks are passed. A shell command and a hook can therefore refer to one session by one value.

Version 2.1.133 exposed the active effort level. Hooks receive it in two ways, through the `effort.level` field of their JSON input and through the `$CLAUDE_EFFORT` environment variable. Commands run by the Bash tool can read `$CLAUDE_EFFORT` as well. On 2.1.133, a Bash tool command can print both values:

```bash
echo "$CLAUDE_CODE_SESSION_ID"
echo "$CLAUDE_EFFORT"
```

A later OpenTelemetry change concerned Claude Code's own reporting rather than its children. Version 2.1.136 introduced `CLAUDE_CODE_ENABLE_FEEDBACK_SURVEY_FOR_OTEL`, an environment variable that re-enables the session quality survey for enterprises that capture the responses through OpenTelemetry.